`AnthropicBedrock` loses Text Completions in the `anthropic` Python SDK 1.x, along with the rest of the SDK. Text Completions is the older interface that sent a single prompt string to `/v1/complete`. Three pieces of it are removed in 1.x:

- the `client.completions.create()` method
- the `Completion` types
- the constants `anthropic.HUMAN_PROMPT` and `anthropic.AI_PROMPT`

Each former completions call, on the Bedrock client or elsewhere, is ported to `client.messages.create()`, the Messages API method.